The Flipsnack connector for Claude, which manages the digital flipbook collections in a Flipsnack account, marks three of its actions as destructive. They are updating a collection, replacing a collection's reader permissions, and deleting a collection. Because of that marking, Claude asks the user before it runs any of the three. Reader permissions are the list of allowed readers for a private collection.